Priya Raman is reviewing a colleague's Model Context Protocol (MCP) server before it goes live. The colleague went through the security points that MCP spells out for authorization, ticked each one, and considers the login flow finished. Priya wonders whether that list is the whole job.

It is only part of it. The MCP authorization specification, version 2026-07-28, places two duties on anyone building an MCP client or server. Implementers MUST consider the MCP-specific security requirements, which cover topics such as token audience validation, token theft, PKCE and open redirection. In addition, they MUST follow the OAuth 2.1 security best practices in OAuth 2.1 Section 7, "Security Considerations".

Priya therefore adds a second column to the review. One column tracks the MCP requirements, and the other tracks Section 7 of OAuth 2.1 (draft-ietf-oauth-v2-1-13). The server passes only when both are satisfied.